**Briefing: Getting Text Embeddings When Building with Claude**

*Based on the embeddings guide in Anthropic's Claude Cookbooks repository.*

**Provider.** Teams that need text embeddings, meaning numeric vectors that represent strings, will not find an Anthropic embedding model, because Anthropic does not offer one. Its preferred provider is Voyage AI, with which it has partnered.

**What Voyage offers.** The guide calls Voyage's embedding models "state of the art." It also says that Voyage has models customized for specific industry domains, giving finance and healthcare as examples, and models that can be fine-tuned for a company.

**Typical uses.** Comparing how similar strings are, or grouping strings into clusters by their distance from each other, makes a wide variety of applications possible. The guide lists search (popular in RAG architectures), recommendations and anomaly detection among them.

**Access.** A developer signs up at dash.voyageai.com, Voyage AI's website, and obtains an API key there. Setting the key as an environment variable is suggested for convenience:

```bash
export VOYAGE_API_KEY="<your secret key>"
```

From that point, two routes lead to embeddings: the official `voyageai` Python package, or plain HTTP requests.

**Capacity per request.** Planning a batch job means respecting two limits, which the guide describes as current. One list of texts can have no more than 128 entries, whether it is passed as `texts` to the Python `embed()` method or as `input` to the HTTP API. The tokens in that list can total up to 320K when the model is `voyage-2` and up to 120K when it is `voyage-code-2`.